**Filling in the architecture notes**

Before adopting hosted agents, a wedding-planning app's lead developer is writing a one-page summary for teammates: how mature the feature is, where it runs, and what happens to a conversation after it ends.

Claude Managed Agents is in beta and uses the beta header `managed-agents-2026-04-01`. It is offered in beta on three platforms: the Claude API, Claude Platform on AWS, and Claude Models on Google Cloud (Anthropic managed).

On storage, sessions are stateful resources. A session's transcript persists until you delete it, so the app should plan its own deletion step if it does not want old planning conversations to remain. The feature is not eligible for ZDR (zero data retention), with one exception: self-hosted Managed Agents under Legacy ZDR. A project that runs on cloud environments falls outside that exception.